`terraform plan` with Anthropic's Terraform provider can't begin until the provider has authenticated, and on the Claude API the credential determines the workspace. The default (unaliased) provider block therefore places its Managed Agents resources in the workspace where its credential acts, and that workspace has to exist before planning. A workspace created during the same `terraform apply` arrives too late, so one apply can't both create a workspace and manage Managed Agents resources inside it.